A semiconductor design firm wants to see Claude Enterprise spend by budget and also by department, and its developer wonders whether labeling a project one way rules out the other.

It doesn't. With project tags (beta), a claude.ai project can carry several tag keys, which are reporting categories, with one value for each key. Consider three projects:

| Project | `cost_code` | `team` |
|---|---|---|
| Market analysis | `CC-4410` | `research` |
| Contract review | `CC-4410` | `legal` |
| Hiring plans | `CC-2075` | `people` |

A report grouped by `cost_code` has two totals. Market analysis and Contract review add up to the `CC-4410` total even though their teams differ, and Hiring plans forms the `CC-2075` total. The limit to design around is the single value per key: Contract review can't hold both `CC-4410` and `CC-2075` under `cost_code`.